**The `jq -e` test on `usage.iterations`, paired with `stop_reason`**

`jq -e` lets a bash condition ask whether a Claude API response has any `fallback_message` entry in `usage.iterations`, the served-by signal of the beta `fallbacks` parameter. The signal includes sticky turns, which have no `fallback` content block. A `stop_reason` comparison comes first, as the fallback model may have refused too.

```bash
if [ "$(echo "$response" | jq -r '.stop_reason')" != "refusal" ] && \
   echo "$response" | jq -e '[.usage.iterations[]? | select(.type == "fallback_message")] | length > 0' > /dev/null; then
  echo "fallback model served this turn"
fi
```